Students in a law school clinic do not author the practice-area guides in Anthropic's legal-clinic plugin; they are redirected to `/legal-clinic:ramp` for onboarding or told to ask their supervisor for a guide. The check relies on the Role entry under `## Who's using this` in `~/.claude/plugins/config/claude-for-legal/legal-clinic/CLAUDE.md`. Anything other than "Supervising attorney" halts the process, and a supervisor caught by this is pointed to `/legal-clinic:cold-start-interview` to set the role. This gate is step 1 of the `/legal-clinic:build-guide` skill.